**Q: My teammates can't install our Zoom Team Chat app. I guess it has to pass Zoom's review and be published before anyone can even try it?**

Publishing is not needed for testing. The Team Chat troubleshooting guide in the partner-built Zoom plugin (anthropics/knowledge-work-plugins) says users can't install an app when it is neither in Local Test nor published, so there are two routes.

For testing, go to Local Test → Generate Authorization URL and share that URL with the team. For production, submit the app for Zoom review and publish it. Letting teammates try the app falls under the first route.